# Code review: a Compliance API filter list for an admin digest

A Python script builds the values it sends as `activity_types[]` to the Compliance API endpoint `GET /v1/compliance/activities`. The digest is meant to report on tokens, usage credit spending and GitHub settings.

```python
ACTIVITY_TYPES = [
    "environment_token_minted",
    "github_token_import",
    "extra_usage_spend_limit_created",
    "github_app_link_allowlist_updated",
]
```

**Comment 1: add the revocation.** `environment_token_minted` records that an environment access token was generated. The Claude Console calls this token an environment key, so use that name in the digest if readers work there. Include `environment_token_revoked` as well. Changes to environments themselves are separate types: `environment_created`, `environment_updated`, `environment_archived` and `environment_deleted`.

**Comment 2: an import event is an attempt.** `github_token_import` is recorded when a user tries to import a personal GitHub access token for use with Claude Code. The digest should print the `result` field, because the outcome can be imported, rejected, or failed.

**Comment 3: spend limits change after creation.** Add `extra_usage_spend_limit_updated` and `extra_usage_spend_limit_deleted`. Decisions on increase requests are `extra_usage_spend_limit_increase_request_approved` and `extra_usage_spend_limit_increase_request_denied`. For full usage credit coverage, add `extra_usage_billing_enabled` (usage credit billing was enabled for an organization) and `extra_usage_credit_granted` (a promotional usage credit grant was claimed).

**Comment 4: label the allowlist event broadly.** `github_app_link_allowlist_updated` concerns the organization's allowlist of GitHub accounts for the Claude GitHub App. It covers switching the allowlist on or off as well as editing the accounts on it, so a label such as "account added" would be wrong for some events.